A custom drag in the browser is built from two separate calls: one that presses the left mouse button and keeps it held, and one that lets it go. In the Claude beta Messages API's browser toolset, the release is `left_mouse_up`. The press-and-hold half takes its location as a `target` of type `BetaBrowserCoordinateTarget` (pixels in the browser viewport), and it is the action called `left_mouse_down`, whose input is `BetaBrowserLeftMouseDownInput`.

```json
{
  "target": { "type": "coordinate", "x": 75, "y": 410 }
}
```